**Forecasting spend before switching on automatic summarization**

*Q: Finance wants a number before we enable auto-summarizing of long chats in the Claude Messages API. I figured it only lowers costs, since prompts shrink. Anything to add on the other side of the ledger?*

Yes, add the summary itself. Threshold compaction (beta, header `compact-2026-01-12`, enabled with a `compact_20260112` edit) summarizes older context once input tokens reach your trigger. To write that summary, the API runs an additional sampling step. That step is billed, and it also contributes to your rate limits, so both your cost forecast and your capacity planning need to include it. Its tokens are reported as a `compaction` entry in the response's `usage.iterations` array, and the top-level `input_tokens` and `output_tokens` fields leave them out.